A newsletter, marketing email or drip email comes out of a campaign in Anthropic's small-business plugin as plain text: subject, preheader and body, shown inline for the owner to send from their own tool. A post for Instagram, Facebook, X/Twitter or LinkedIn gets different treatment, arriving as a Canva design with a caption and a scheduled HubSpot post. These two routes are labeled `Text-only` and `Canva (social)`, and the split is defined by the canva-creator skill.